**Reaching a collector while keeping proxy-only egress on**

An operator who runs the Claude apps gateway with proxy-only egress, and who also needs telemetry to reach an internal collector, should make the change in the proxy: permit the collector's address there, and let exports flow through. The usual shortcut of exempting the collector from the proxy does not fit this setup. A single exemption is enough to leave proxy-only egress switched off, so the variable to leave without entries is `NO_PROXY`.